`/v1/skills` is the collection path in the Claude API's beta Skills API, and it accepts two HTTP methods that do different things. Sending POST to it runs Create Skill, which makes a new skill. Sending GET to it runs List Skills, which lists skills. The path is identical in both cases, so the method alone decides the operation.

```
POST /v1/skills
GET  /v1/skills
```